Someone who wants current documentation available to a large language model or an AI code editor can find an entry for that purpose in the Claude marketplace. The entry describes itself with the line "Up-to-date docs for LLMs and AI code editors" and can be added to Claude directly from its page. That entry is Context7, and its address is claude.com/marketplace/plugins/context7-connector.